An engineer on a greenhouse-monitoring product wrote a small function that ranks Claude models by guessed strength and approves any helper model ranked above the working model. Some approved combinations still get rejected.

The helper role is the advisor in Claude's advisor tool (beta, type `advisor_20260301`), where an executor model consults an advisor model mid-generation. The general pairing rule sets two minimums. The advisor has to match or exceed the executor's capability, and it also has to match or exceed Claude Sonnet 4.6's.

That rule is a guide, and a homemade ranking cannot stand in for it. Each executor has an explicit list of supported advisor models, and the list decides. A Claude Sonnet 5.5 executor, for example, accepts `claude-sonnet-5-6` but not `claude-opus-4-8`. The engineer should replace the ranking with a lookup of those lists, since invalid pairs return a `400 invalid_request_error`.